**A campaign rulebook that rides along with every turn**

Players of a tabletop role-playing companion chat with Claude for hours. Every request repeats the rulebook and the whole story so far, so the developer watches both the wait and the bill climb as a campaign goes on.

Prompt caching on Claude Platform addresses both. It reuses a prompt prefix (the beginning of the prompt) that was cached from a recent request, which reduces processing time and cost.

Since the story keeps getting longer, automatic caching is the natural form to use. The developer adds one `cache_control` field at the top level of the request. Claude Platform then puts the cache breakpoint, the spot that marks the end of the cached prefix, on the last cacheable block. As new turns are appended, the breakpoint moves forward with the conversation, so the app has no marker position to manage.